**Troubleshooting: a Claude agent with thinking uses more tokens than `max_tokens` suggests**

*Symptom.* An application on the Claude API sets `max_tokens`, turns on thinking, and gives Claude tools. A single user question ends up consuming more tokens in total than the `max_tokens` value, and no error appears.

*Cause.* `max_tokens` is a per-request limit. One user question can start a tool loop, in which Claude calls a tool, the application sends back the result, and Claude carries on. All of those requests belong to one assistant turn, and each is limited separately. Nothing in `max_tokens` adds them up.

Input charges contribute as well. Thinking that Claude wrote earlier in the turn is billed as input on the later requests of the same turn, so the input line of the bill includes reasoning that the application sent back with its tool results.

*Fix for the length of the turn.* Use a task budget, which gives Claude a target for the entire turn. Keep `max_tokens` for the job it does, which is limiting each individual request.

*What to check for the input side.* Look at prompt caching. Thinking blocks are cached along with the tool results that come after them. Confirm also that the `thinking` setting stays the same from the start of the turn to its end, since a change between a tool call and its result makes cached messages miss.

*What to avoid.* Trimming thinking blocks out of the assistant message is the wrong way to cut input. Editing, reordering or dropping some blocks of a run returns a 400 error, and dropping all of them makes Claude lose that reasoning even when the request succeeds.